Every time Elena updates the legal team's contract plugin, she records what changed in a separate spreadsheet that nobody remembers to open. She'd like the explanation to live next to the update.

Create Plugin Version in the Claude Enterprise Plugins API has an optional `release_notes` form field for this. The text is stored with the version and appears in its version history in claude.ai. It can be up to 5,000 characters long.

```bash
curl https://api.anthropic.com/v1/organizations/plugins/$PLUGIN_ID/versions \
    -H 'Content-Type: multipart/form-data' \
    -H 'anthropic-version: 2026-10-21' \
    -H "Authorization: Bearer $ANTHROPIC_API_KEY" \
    -F 'files[]=@plugin.zip' \
    -F 'release_notes=Adds a renewal clause checklist.'
```

The response returns `release_notes` as supplied. When an upload includes none, the returned field is null.